Release manager Diego split his release process into three Claude Code slash commands that run one after another and pass progress along in a file. He wants to confirm that each step picks up where the last one stopped and that nothing is left behind at the end.

That is the Command Sequence scenario in the testing-strategies reference of the command-development skill, which belongs to the plugin-dev plugin in anthropics/claude-plugins-official. It tests a multi-command workflow by following its state file, the file that carries information between invocations:

```bash
> /workflow-init
# Verify: State file created

> /workflow-step2
# Verify: State file read, step 2 executes

> /workflow-complete
# Verify: State file cleaned up
```

Diego runs his own three commands in order. After the first he looks for the state file, after the second he confirms that it was read and the step executed, and after the last he confirms that it was cleaned up.